**Retriever.search (Python)**

`search` is the query method of the Python `Retriever` class for hybrid search in Claude Academy's "Claude with Amazon Bedrock" course. It takes `query_text`, `k` (default 1) and `k_rrf` (default 60). The method gets results from all indexes, tracks each document's rank across systems with `enumerate`, applies the Reciprocal Rank Fusion (RRF) formula, and returns merged, sorted results. The outline below marks several of those steps with comments rather than full code.

```python
def search(self, query_text, k=1, k_rrf=60):
    # Get results from all indexes
    all_results = []
    for idx, results in enumerate(all_results):
        for rank, (doc, _) in enumerate(results):
            # Track document ranks across systems
            # Apply RRF formula
            # Return merged, sorted results
```